gtm-container-audit is a skill in Google Tag Manager Skills by PaidSync.ai, PaidSync's plugin in the Claude marketplace. It audits a Google Tag Manager container, working either from the container's export or from the live container. The audit covers, among other items, every tag by vendor and type, what each tag fires on, paused tags, tags with no trigger and duplicate base tags.